**Professional standards in the earnings-analysis skill**

Within the earnings-analysis skill of Anthropic's anthropics/financial-services GitHub repository, the writing style checklist has a group of items titled "Professional Standards". It sets four requirements for an earnings update report: the tone stays institutional, the terminology is consistent throughout the document, no informal language appears, and financial notation is used properly. The group is part of the quality control checklist to verify before the report is delivered.